`ORCH_JOURNAL` is the environment variable that sets the journal file path in Anthropic's Python example of an orchestration mode, a Claude API session switch for default fan-out to parallel subagents. When it has no value, the path falls back to `orchestration_journal.json`. The same group of constants selects the model `claude-opus-5-6` and a request timeout of 600 seconds.

```python
MODEL = "claude-opus-5-6"
REQUEST_TIMEOUT_SECONDS = 600
JOURNAL_PATH = os.environ.get("ORCH_JOURNAL") or "orchestration_journal.json"
```